**Test plan: side-by-side trial of a new model on a Claude Managed Agents agent**

**Objective.** Decide whether a data-cleanup agent on Claude Managed Agents (beta) should move to a new Claude model, without touching the production agent until the results are in.

**Setup.** Make a copy of the agent and give it:

- the new model;
- draft prompts, written from the new model's prompting guide and covering the system prompt, the skills and the messages our client sends;
- the settings we intend to ship, and the advisor (the second model that the agent consults), if any.

**Out of scope.** `max_tokens`, `thinking` and the conversation history are managed by the service and need no change.

**Settings to state explicitly.** Pick `effort` anew, starting at the new model's recommended level. An update that omits it gets a default level if the model takes one, which might not equal the model's Messages API default. An omitted `speed` becomes `"standard"`; `"fast"` selects fast mode at premium prices, which matters when comparing cost.

**Procedure.** Run typical tasks on both agents and record results, cost and latency. Watch the progress panel as well: on some models, including Claude Opus 5.5, longer text between tool calls might come through as an `agent.thinking` event with no text instead of an `agent.message`. If updates go missing, prompt for one short sentence each.

**Rollout.** Retrieve the production agent and resend every setting to keep, because the update replaces the whole `model` value (Python):

```python
updated_agent = client.beta.agents.update(
    agent.id,
    version=agent.version,
    model={
        "id": "claude-opus-5-6",
        "effort": "medium",
        "inference_geo": "us",
    },
)
```

Adjust or remove those settings to match the trial. If the new model doesn't support one of them, the API returns a 400 error and the agent remains unchanged.